**Q: How does the agent learn that my slow custom tool is halfway done? And if a subagent made the call, does the update go to it?**

It learns from a message that your client sends. In Claude Managed Agents with async tools (beta, header `managed-agents-2026-04-01`), a call has only one result, so a custom tool can't send progress through the call while it runs. Send a message instead, for example "The dataset export has finished 6 of 12 files," and keep the result for the end.

The reader of that message is the primary thread. This holds even when a subagent made the call, so word the update for the primary thread and name the work that it describes.